**Loading stored memory at the start of a new conversation**

An application opens a new Claude API conversation and has stored memory plus a `CLAUDE.md` that other people can edit. For each, it asks whether the user would expect Claude to trust the content. When the answer is no, indirect prompt injection is the risk, which rules out the `system` prompt, any system message, and the text of a user message. What remains, for the initial load as much as for later versions, is a `tool_result` block.